Bash tool version `bash_20250124` on the Claude API lets Claude ask for shell commands that your own application executes and reports back on. It is the current version, and requests that declare it need no `anthropic-beta` header. Model support starts at Claude Sonnet 3.7, which has been retired, and covers each model released after it, so all current Claude models accept it.

```python
client = anthropic.Anthropic()

response = client.messages.create(
    model="claude-opus-5-6",
    max_tokens=1024,
    tools=[{"type": "bash_20250124", "name": "bash"}],
    messages=[
        {"role": "user", "content": "List all Python files in the current directory."}
    ],
)
```

This Python call to `claude-opus-5-6` sets no beta header.